**Permissions for MCP tools that plugins bring**

A tool with a dot or a space in its name came under permission rules when Claude Desktop v2.110.0 shipped on 2026-09-15. In third-party (3P) deployments, that release also brought every installed plugin's MCP servers within reach of tool permissions, locally running ones included. The entries that gained this broader scope are the ones in `orgPluginSettings` and `managedMcpServers`.